**Corporate Legal plugin**

Corporate Legal is a plugin listed in the Claude marketplace at claude.com/marketplace/plugins/corporate-legal. Its listing describes four kinds of work. The plugin runs mergers and acquisitions (M&A) diligence at scale with cited tabular review. It builds disclosure schedules and closing checklists. It drafts board consents and minutes in house format. It also tracks entity compliance deadlines across jurisdictions.